# How to Install the Lua Language Server for the lua-lsp Plugin

The lua-lsp plugin in anthropics/claude-plugins-official is a Lua language server plugin for Claude Code. Its README sets out three routes for installing the server, whose package is named `lua-language-server`. Pick the route that matches your machine.

## Route 1: Homebrew on macOS

On a Mac, the README uses Homebrew, and the command is a single line:

```bash
brew install lua-language-server
```

## Route 2: A package manager on Linux

For Linux, the README gives a separate command for each of three distribution groups. Run the one for your system:

```bash
# Ubuntu/Debian (via snap)
sudo snap install lua-language-server --classic

# Arch Linux
sudo pacman -S lua-language-server

# Fedora
sudo dnf install lua-language-server
```

All three Linux commands begin with `sudo`. Only the Ubuntu/Debian command, which goes through snap, carries the `--classic` flag, so copy it in full.

## Route 3: Manual installation

The third route uses no package manager command. Under "Manual Installation", the README says to download pre-built binaries from the releases page of the Lua Language Server project:

https://github.com/LuaLS/lua-language-server/releases

Since these binaries are pre-built, this route is a download of the ready-made server. The README ties the Homebrew route to macOS and the package manager route to Linux, and it attaches no operating system to the manual route.